**Listing `tools` and the `memory` exception (Claude Agent SDK)**

A list in the `tools` field of a Claude Agent SDK subagent definition gives the subagent, a separate agent instance spawned by the main agent, the tools named in that list. The `memory` setting changes the outcome. With `memory` enabled, the subagent also gets Read, Write, and Edit, on top of whatever the list contains. For example, this list normally yields three tools:

```python
tools=["Read", "Grep", "Glob"]
```

If the same subagent has `memory` enabled, it holds Write and Edit as well, so the list alone no longer describes everything it can use.